Telemetry destinations became available outside beta in version 1.22.0 of the Anthropic TypeScript SDK, released on 2026-12-16. The beta telemetry destinations resource changed in three ways in that release: it stopped sending a beta value by default, its deprecated fields were removed, and it came to have the same fields as the generally available API.